A platform administrator, Viktor, wrote a pattern that hides the secret portion of a connection string from commands in Claude Code's sandbox. Then one developer switched to a differently formatted string, the pattern missed, and the whole value reached the sandbox in the clear.

The field Viktor needs is `onExtractNoMatch`, on his `mask` entry in `sandbox.credentials.envVars`. It decides what Claude Code does when `extract`, the regular expression that selects the text to mask, matches nothing:

- `"warn"`, the default, passes the variable through unmasked.
- `"deny"` removes the variable from the environment sandboxed commands start with.
- `"error"` stops sandbox setup until the configuration is fixed.

Viktor wants a miss to be noticed at once, so he adds `"onExtractNoMatch": "error"` in managed settings. He can't do the same on entries that use `decode` for JSON Web Tokens, since those accept only `"warn"`.